Seven tools address Zendesk help center content from within Claude. Three have listing names: `C_helpcenter_listArticles`, `C_helpcenter_listCategories` and `C_helpcenter_listSections`. One is named for showing an article, `C_helpcenter_showArticle`, and one for creating an article, `C_helpcenter_createArticle`. The last two are named for updates, `C_helpcenter_updateArticle` and `C_helpcenter_updateTranslation`. The plugin that lists this set is Zendesk MCP Bridge, found in the Claude marketplace.